The TypeScript Claude Agent SDK, published on npm as `@anthropic-ai/claude-agent-sdk`, gives its Node.js version as 18+, meaning version 18 or later. The SDK is Anthropic's tool for programmatically building AI agents with Claude Code's capabilities, so 18+ is the figure to compare with the Node.js version of a project that will use it.